**Enterprise Admin API keys that carry `write:claude_tag`**

An Enterprise Admin API key with the `write:claude_tag` scope can change the plugins of a Claude Tag Bundle in the beta Claude Tag API, which only Claude Enterprise organizations can use. A Bundle gives Claude tools in Slack and loads plugins, with components such as skills, hooks, and MCP servers, into Claude's sessions. The scope alone is enough to add a plugin, which means the key's holder can add code to those sessions. Limit who holds a key with this scope.